Anthropic Human Review becomes something an Organization Admin can turn off after the terms of Enterprise Frontier Safeguards (EFS), a beta, are accepted. Doing so has a lasting consequence on Claude Platform and on Claude Models on Google Cloud (Anthropic managed). Turning the review off for a workspace turns on Access Transparency for that workspace. Access Transparency records Anthropic personnel access to the data it covers, and it can't be turned off once it's on.